Shifting requests from Claude Fable 5.1 or Claude Fable 5 to Claude Fable 5.2 moves them out of the rate limit that those two older models share and into a separate limit belonging to Claude Fable 5.2 alone. Shifting requests from Claude Mythos 5.1 or Claude Mythos 5 to Claude Mythos 5.2 leaves them under the same limit, since a single combined rate limit covers all three Mythos models.